**Finding the threads of a session on Amazon Bedrock**

To see which threads a given session has in the beta Managed Agents API for Amazon Bedrock, a client sends a `GET` request to that session's `threads` path. The only placeholder to fill in is `session_id`, the identifier of the session:

```
GET /anthropic/v1/sessions/{session_id}/threads
```

On Amazon Bedrock this route starts with the prefix `/anthropic/v1`. Anthropic's API reference names the operation List Session Threads.